An office manager at an architecture studio is writing a one-page guide for colleagues who have just started with Claude for Work. Her draft says that the thumbs icons under replies are "just a way to tell Anthropic about mistakes." A coworker asks whether that is the whole story.

The guide needs a fuller line. For feedback submitted from its commercial products with the thumbs up/down button, Anthropic names four possible uses: analyzing the effectiveness of its services, conducting research, studying user behavior, and training its AI models. These uses apply as permitted under applicable laws.

The training use deserves a mention in her guide because it differs from the default, under which Anthropic does not train on inputs or outputs from commercial products such as Claude for Work and the Anthropic API. She can add that Anthropic de-links the feedback from user and customer IDs before using it.